**Switching our Helm install over to certificates we manage ourselves. An old setup token for the MCP tunnel is still sitting in claude.ai, but we won't use it, so it can just stay there, right?**

No. On a Claude Enterprise MCP tunnel, a setup token is what lets the stack's setup component add a certificate authority (CA) to the tunnel through the tunnel certificate API, which is in beta. When you bring your own certificates and the tunnel already has one of these tokens, revoke it first and check which CAs the tunnel has. Only after that do you set up the certificates. The rule covers both options that count as your own certificates: "Your own CA" and "Your own server certificate". When the install instructions reach the revoke step later, you can skip it because it's already done.